Members of a motoring club fill in a long web form to see what car insurance would cost per month, and the club's developer wants the support chat to collect those details instead. Anthropic's customer support agent guide defines a client-side tool for this job, `get_quote`, used with `claude-opus-5-6` and the Anthropic Python SDK:

```python
{
    "name": "get_quote",
    "description": "Calculate the insurance quote based on user input. Returned value is per month premium.",
    "input_schema": {
        "type": "object",
        "properties": {
            "make": {"type": "string", "description": "The make of the vehicle."},
            "model": {"type": "string", "description": "The model of the vehicle."},
            "year": {
                "type": "integer",
                "description": "The year the vehicle was manufactured.",
            },
            "mileage": {
                "type": "integer",
                "description": "The mileage on the vehicle.",
            },
            "driver_age": {
                "type": "integer",
                "description": "The age of the primary driver.",
            },
        },
        "required": ["make", "model", "year", "mileage", "driver_age"],
    },
}
```

All five parameters are required. `make` and `model` are strings, while `year`, `mileage` and `driver_age` are integers. It is the only tool in that example. The definition calculates nothing itself: it signals the club's application to compute the premium from the arguments Claude specifies.